Whichever Claude model an application calls, it can ask the Messages API to explain why a prompt cache miss happened, provided the traffic goes through the Claude API or through Claude Models on Google Cloud (Anthropic managed). The request to `/v1/messages` needs one addition, an object naming the previous response's `id`:

```json
"diagnostics": { "previous_message_id": "msg_01Xyz..." }
```

Sending that `diagnostics` object is the opt-in for the feature called cache diagnostics. A conversation's opening request passes `null` as the `previous_message_id`.